**One response, four kinds of block**

A finished script's output, a sentence from Claude, a new script and that script's tool requests can all arrive together in a single Claude API message. The November 24, 2025 Claude Cookbook expense example showed this with `claude-sonnet-4-6`: the message ended with stop reason `tool_use` and contained, in order, a Code Execution Result block, a Text block ("Now let me check if any of these three employees have custom budget exceptions:"), a Server Tool Use block and Tool Use blocks. Such mixed responses occur with Programmatic Tool Calling, where Claude's code invokes the tools.